**The error "Output refers to sensitive values" for a webhook URL**

A root module output that forwards an organization webhook's address stops with "Output refers to sensitive values" unless it has `sensitive = true`. The reason is that a webhook URL may contain a credential, so it is hidden in plans as `(sensitive value)`. The attribute concerned is `url` on `anthropic_beta_organization_webhook` and on that type's two data sources, which version 0.2.0 of the Anthropic Terraform provider marked sensitive on 2026-12-15.